Usage credits can be disabled completely on Claude Team and seat-based Enterprise plans, and the choice belongs to Owners and Primary Owners. The feature normally lets members continue beyond their seat's included usage. With it turned off, members of the organization are unable to keep working once they reach their usage limits and need to wait for those limits to reset.